An editor at a recipe site runs a thorough check of ingredient files, turns thoroughness off to chat about headlines, then turns it on again. The developer wonders whether a one-line nudge is what Claude should get at that point.

Anthropic's orchestration mode example for the Claude API (Python SDK, `claude-opus-5-6`) sends the whole text again. Its `ModeAgent` class toggles a delegate-to-subagents mode with mid-conversation system messages, and delivering the exit notice also clears the announced flag:

```python
if self._exit_pending:
    self._exit_pending = False
    self._mode_announced = False
    due.append({"role": "system", "content": MODE_EXIT})
```

When the mode is later re-enabled, the next user turn finds it unannounced. The agent appends the full `MODE_ENTER` text, not the brief `MODE_REFRESH`, and sets `_turns_since_reminder` to 0. Check which models and platforms support mid-conversation system messages first.